**What the example insurance assistant collects before quoting**

Two pieces of text and three whole numbers are needed before Anthropic's sample Claude API support chatbot (Python) can price a policy: the vehicle's make and model as strings, then the manufacturing year, the mileage and the primary driver's age as integers. They map to the required parameters `make`, `model`, `year`, `mileage` and `driver_age` of the chatbot's single application-run tool, which is identified like this:

```python
"name": "get_quote",
"description": "Calculate the insurance quote based on user input. Returned value is per month premium.",
```